**Q: After purging a project I expected every trace to be gone from `~/.claude/`, but the plan printed notes about `shell-snapshots/` and `backups/`. Did something fail?**

Nothing failed. Claude Code's `claude purge` command leaves `shell-snapshots/` and `backups/` alone because those directories are not project-scoped, and it warns about them in the plan output:

```text
shell-snapshots/ are not project-scoped and will not be touched
backups/ may still contain this project entry in old .claude.json snapshots (/home/user/.claude/backups)
```

The second line deserves attention. The purge removes the project's entry from `~/.claude.json`, but older snapshots of that file in `backups/` may still contain it. You can delete `backups/` yourself, at the cost of the earlier copies you could restore `~/.claude.json` from.